A status dashboard that must show each change of state across a team's Claude Managed Agents sessions will develop holes if incoming webhooks are its only input. Anthropic tries each event at most three times per endpoint and then discards it, with no queue and no indication of loss. Webhooks remain useful as a prompt to refresh the display. To close the holes, the dashboard also lists or fetches the sessions directly and corrects its records from the result, a step known as reconciling.